**Audience and message in the campaign-plan skill**

The marketing plugin in Anthropic's knowledge-work-plugins repository includes a skill called campaign-plan, run with `/campaign-plan`. It builds campaigns on a five-part framework: objective, audience, message, channel and measure. The audience and message parts are linked, because the audience has to be defined specifically enough to guide messaging and channel decisions.

The skill describes an audience along four dimensions. Demographics cover role or title, seniority, company size and industry. Psychographics cover motivations, pain points, goals and objections. The behavioral dimension records where people consume content, how they buy and what they have engaged with before. Buying stage asks whether they are unaware of the problem, researching solutions or ready to buy.

These details are then condensed into a brief audience profile, which the skill distinguishes from a full persona. Its template reads:

> "[Role] at [company type] who is struggling with [pain point] and looking for [desired outcome]. They typically discover solutions through [channels] and care most about [priorities]."

Messaging has four components. The core message is one sentence that captures what the audience should think, feel or do. Beneath it sit 3-4 supporting messages, which provide evidence, address objections or elaborate on benefits. Each supporting message gets proof points, meaning data, case studies, testimonials or third-party validation. The last component is differentiation, a statement of what makes the offering different from alternatives. The skill counts doing nothing as one of those alternatives.

Objections appear in both parts: they are gathered under psychographics when the audience is defined, and answering them is one of the jobs a supporting message can do.